**Blocking network loads from embedded content**

Leaving CDN scripts, remote fonts and remote images out of a custom page for a `claude-api` skill eval or hillclimb covers what the author writes, but embedded content has to be prevented from reaching the network too. A policy string handles this, and images are placed in the file as `data:` URIs to work under it:

```
default-src 'none'; script-src 'unsafe-inline'; style-src 'unsafe-inline'; img-src data:
```

That string belongs in a `Content-Security-Policy` meta tag in the page.